**Q: I was about to write backoff logic for 429s from the Claude API. A coworker says the Python SDK may handle some of that. Which failures does it retry by itself?**

Your coworker is right. The Anthropic Python SDK automatically retries these failures:

- connection errors
- HTTP 408
- HTTP 409
- HTTP 429
- any HTTP status of 500 or above

It uses exponential backoff, meaning the wait grows between attempts, and the default is 2 retries. You get this from a plain `anthropic.Anthropic()` client with no configuration. If 2 retries is the wrong number for your workload, change `max_retries` on the client or for a single call through `with_options()`.